root-cause-capa, a skill in the Claude for Manufacturing plugin, lists six phrases in its description that signal when it should be used: "why did this happen," "root cause," "write the 8D," "investigate this nonconformance," "CAPA," and "the customer wants a corrective action report." An 8D is a corrective action report in eight sections, a nonconformance is a failure to meet a requirement, and CAPA means corrective and preventive action.